An IT manager at a publishing house, Dmitri, has been told to keep the company's AI bill predictable. His only method so far is an occasional all-staff email asking people to "go easy," and he can't tell whether it changes anything.

Claude Enterprise gives admins like him five main levers over token consumption. He can set spend caps. He can configure role-based access controls, which group users so that their access to Claude surfaces and budgets is managed as a unit. He can educate users, for example by explaining in onboarding that Claude Code and Claude Cowork use many more tokens than chat. He can steer people toward the right model and effort level for each task. Finally, he can measure what the spend produces.

Admins who proactively configure spend limits and educate users can reduce waste and preserve capacity for high-value use cases.